**`registration_pending`**

`registration_pending` is the error code that the Plugins API's Create Plugin endpoint (`POST /v1/organizations/plugins`) returns with HTTP status 503. It means the Plugin and its version were stored but are not yet usable in claude.ai. In `details`, `plugin_id` and `plugin_version_id` identify what was stored. Do not retry the create, because the retry would return `plugin_name_taken`. Create a version on the stored Plugin instead, which completes it. The Plugins API is available only to Claude Enterprise organizations, not to Claude Platform (Claude Console) organizations or organizations with HIPAA readiness enabled.